**Zoom Apps SDK Layers API (v1.5)**

The Layers API, version 1.5, is the part of the Zoom Apps SDK that builds immersive video layouts and camera overlays. It is described in the reference file `layers-api.md` of the zoom-apps-sdk skill, which belongs to the partner-built Zoom plugin in the GitHub repository anthropics/knowledge-work-plugins. According to that file, the API needs Zoom Client v5.10.6 or later, and any app that uses it is categorized as an "Immersive App" on the Marketplace.